Writing a brief and choosing how creators will be paid are two steps in launching a Hermoso creator campaign, in which a brand pays creators to post about it. The payout choices are a pool, a payment per approved post, or a rate per 1,000 verified views. Setting up and running the campaign is the job of run-creator-campaign, a skill in the Hermoso Creators & Affiliates plugin listed in the Claude marketplace.